social-accessibility-review is one of the Agent Skills in the Social Posts Skills - Automations.app plugin from the Claude marketplace. It reviews three kinds of material: organic post copy, visual briefs and captions. The review looks for content that is clear, inclusive and understandable, and the skill provides actionable corrections along with it.